A florist's ordering assistant starts a fresh conversation for every question, so it fetches the same grower's terms again each time the owner asks about another flower. The developer is sketching a way to inject remembered lookups into the prompt.

Keeping one `messages` history on the Claude API covers this. Tool results, the `tool_result` blocks that carry a tool's output back to Claude, stay in that history, and Claude can use them on a follow-up without calling the tool again.

Anthropic's inventory example, written in Python for `claude-opus-5-6` with illustrative output, shows the effect. The first turn calls `get_record` for product MUG-7 and supplier SUP-2. The second turn asks whether MUG-9 can share an order. Claude calls `get_record` only for MUG-9 and takes SUP-2's 200-unit minimum order from the first turn's result. The florist's developer gets the same opportunity by appending each question to the existing list.